Why does a hand-entered variant total fail to change the number in a hillclimb eval report? In the Claude API skill's tooling, per-row data takes precedence. Suppose a metric is graded on individual examples and a different overall value is also written on the variant. A single appearance of that metric in any example's `scores` is enough for the renderer to disregard the variant-level entry. The ignored value sits in `variants[].metrics` of the hillclimb state schema (v2), a field reserved for metrics absent from all rows.